Before a big launch, the engineering manager of a veterinary-clinic note-taking product has to list every dependency that could shift underneath the team. One planned piece lets each clinic group pay for its own Claude usage, and she wonders how stable it is.

That piece is Linked billing, part of Claude Platform OAuth, and it belongs on her list. Claude Platform OAuth is a Beta Service, meaning prerelease software. Anthropic provides it under the developer's agreement, such as the Commercial Terms of Service, together with the Service Specific Terms. While the beta runs, endpoints, parameters, and behavior can change, and the service might not be suitable for production use. Her launch plan should record it as a beta dependency and leave engineering time to adjust the integration if something changes.